**Decision guide: which Webex Meetings tool matches a task**

Claude's marketplace includes a plugin called Webex Meetings, found at claude.com/marketplace/plugins/webex-meetings. It can be added to Claude and offers AI-powered workflows for Webex meetings. According to its listing, the plugin streamlines meeting management in three ways: automated scheduling, transcript access, and recaps. It supplies eight tools, meaning named operations, and the guide below matches each one to a task on the basis of the tool's name.

**When the task concerns scheduling.** Setting up a new meeting matches `webex-create-meeting`. Changing an existing meeting matches `webex-update-meeting`, and removing one matches `webex-delete-meeting`.

**When the task is to look up meetings.** A list of meetings corresponds to `webex-list-meetings`. For the status of a meeting, the matching name is `webex-get-meeting-status`.

**When the task involves transcripts or recordings.** Transcript access lines up with `webex-list-transcripts`. Recordings have a separate tool, `webex-list-recordings`.

**When the task is a recap.** The name closest to the recaps that the listing advertises is `webex-get-meeting-summary`.

These four groups cover the plugin's full tool list. Three tools create, update or delete a meeting, two list meetings or get a meeting's status, two list transcripts or recordings, and one gets a meeting summary, for a total of eight.